**Q: Can I choose any AWS region for Claude Desktop on 3P with Amazon Bedrock and assume the Claude models will be there?**

A: Don't assume it; confirm it first. Before enabling anything, open AWS's list of models by region and check that AWS offers the Claude models you intend to deploy in the region you plan to set as `inferenceBedrockRegion`. The list is at https://docs.aws.amazon.com/bedrock/latest/userguide/models-region-compatibility.html#model-regions-anthropic.

After that check, enable the models in the AWS account that hosts Amazon Bedrock. For a commercial account, you do this in the Amazon Bedrock console for that same region. The region to check is the Amazon Bedrock region, which may differ from the region where IAM Identity Center is enabled.